**Q: Coming from libraries where the reply is just a string. What does the Claude Java call actually return, and how do I print the answer?**

In the Anthropic Java SDK, `client.messages().create(params)` gives you a `Message`, from `com.anthropic.models.messages`. The reply text sits inside the message's content blocks, which are the items you get from `content()`. To print it, stream the blocks, keep those that hold text, and read each one:

```java
import com.anthropic.models.messages.Message;

Message response = client.messages().create(params);
response.content().stream()
    .flatMap(block -> block.text().stream())
    .forEach(textBlock -> System.out.println(textBlock.text()));
```

Notice that `text()` appears twice. The first call, on `block`, gets at the text block. The second, on `textBlock`, yields the words that are printed. Here `client` is your `AnthropicClient` and `params` is a `MessageCreateParams` built earlier.